Investment Impact is the main content of page 1 in the earnings-analysis skill's report template, found in Anthropic's anthropics/financial-services repository. It consists of 3-4 bullets, each opening with the ■ character and a bold header and continuing with a paragraph-length explanation. The template's examples cover four topics: the results beat and what drove it, the year-over-year margin change in basis points (hundredths of a percentage point), guidance raised, maintained or lowered and what that implies, and the rating with its price target.